Short is not enough if an important detail went missing, so a good legal summary trims to the essentials while keeping what matters. Across a collection of contracts a second expectation appears, which is that the fifth summary be organized and approached the same way as the first. When evaluating Claude's output, the first quality is named conciseness and the second, which applies to multi-document work, is named consistency.